The final `tool_result` in a computer use batch (several `computer_toolset_20260801` calls in one Claude response) can carry a screenshot that Claude never requested. If the batch's last action isn't `screenshot`, the application may append an `image` block to that result, so Claude always receives the current screen and no round trip is spent asking for it. Prompting Claude to close each batch with a screenshot is the alternative.

```json
{
  "type": "tool_result",
  "tool_use_id": "toolu_01Ppr3sZ3TnE9m6VUu4RyH2K",
  "toolset_name": "computer",
  "content": [
    { "type": "text", "text": "OK" },
    {
      "type": "image",
      "source": {
        "type": "base64",
        "media_type": "image/png",
        "data": "iVBORw0KGgo..."
      }
    }
  ]
}
```